To get a warning whenever a `console.log` statement is being added, a hookify user can look at an example that ships with the plugin. Hookify, found in the anthropics/claude-plugins-official repository on GitHub, describes its rules in lightweight markdown files with YAML frontmatter, so no `hooks.json` file has to be edited. The rule that handles this case is called `warn-console-log`, and it is defined in `plugins/hookify/examples/console-log-warning.local.md`.